**Capacity planning: how many open requests per conversation during async compaction?**

*Sizing a service on the Claude API. We assume one in-flight call per chat session.*

Plan for two during summarization. Background compaction (also called async compaction, in beta under `compact-2026-09-04`) sends a summary request that runs while the conversation keeps making its normal calls, so your application has two requests open at once for as long as the summary takes.

That summary request gets no exemption from rate limits: it is counted like any other request. Each conversation should have just one compaction request pending at a time, since another must not start until the current one is swapped in or has failed.